**How `schema_enforcement_failed` looks through two other interfaces**

`schema_enforcement_failed`, the stop reason for Claude API structured output that doesn't match its schema (models later than Claude 5.5), is accompanied by different values in two places:

- **Batch results:** the result type is `succeeded`.
- **OpenAI SDK compatibility:** `finish_reason` is `length`.

The second value is shared. A response that hits the token limit also reports `length`, so that value alone doesn't reveal which of the two causes applied.